A marketplace plugin in Claude Code remains off for as long as no settings scope holds an entry for it. Installing the plugin creates that entry, with the value taken from `defaultEnabled`. Later changes need no hand editing, since turning a plugin on or off through `/plugin` or `claude plugin enable` records the choice in settings. The key that stores these on/off entries is `enabledPlugins`.